**`Advisor will not activate on the main model` notification**

This notification belongs to interactive Claude Code sessions. It reports that the advisor model you chose ranks below the session's main model, so the advisor isn't attached to the main model's requests. The full text also warns that subagents can go on using the advisor, with a possible increase in token use, and it ends with a pointer to `/advisor`:

```text
Advisor will not activate on the main model (advisor is less capable). Subagents may still use it and may use more tokens · /advisor
```